**Asking Claude a follow-up question in the same message as tool output**

A follow-up question can travel with tool output on the Claude API, provided it comes last and the assistant turn used only client tools:

```json
[
  { "type": "tool_result", "tool_use_id": "toolu_01" },
  { "type": "text", "text": "What should I do next?" }
]
```

Leading with text, such as "Here are the results:", triggers a 400 error. There is also a case where no text is allowed: when the same turn included a server tool call that has no result block yet, the message may contain only `tool_result` blocks.